Seat pricing on usage-based Claude Enterprise plans is set per user per month and billed annually. A usage-based plan is one where consumption is charged separately from the seat fee. All such Enterprise plans use the same seat pricing, so it applies equally to self-serve plans and to sales-assisted plans.